Certain messages stay unreadable however often a platform offering Enterprise Frontier Safeguards (EFS) on Claude Platform asks for them. Those from a workspace linked to a user profile, now or in the past, are closed to keys and access tokens alike. Those in the organization carrying the customers' traffic are closed to access tokens. After a 404 on a message read, review falls to the customer if the bucket is theirs to hold. Otherwise the platform, as holder, searches the bucket for the message's Transcript.